"What number goes in this box?" asks the systems administrator at a municipal library network. He is filling in how long the relay in front of the model should wait for an answer. The library's cataloging agent receives each model reply whole, and so far he has been adding a minute whenever something breaks.

The number comes from the agent's self-hosted Claude Managed Agents server. Its `limits.model_call_timeout` setting defaults to 20 minutes. When streaming is off, the read timeouts of the model gateway (the relay that carries model calls) should be raised to match that setting. The same applies to the gateway's proxies, so he changes each of them and not only the gateway.

If the library has changed `limits.model_call_timeout` from its default, the configured value is the one to match. Streaming is off only with the `gateway` provider and `inference.gateway.streaming` off.